**Where to find the Zoom Windows Meeting SDK's audio declarations**

To learn which audio callbacks an app must handle and which audio actions it can trigger in the Zoom Windows Meeting SDK, a developer needs only one file. The callbacks belong to the listener interface `IMeetingAudioCtrlEvent`, and the actions belong to the controller interface `IMeetingAudioController`. The Zoom plugin's architecture guide (partner-built, in anthropics/knowledge-work-plugins) locates both in `SDK/x64/h/meeting_service_components/meeting_audio_interface.h`, which its example code pulls in like this:

```cpp
#include <meeting_service_components/meeting_audio_interface.h>
```